Three Anthropic hostnames, one port, and no inbound rules summarize the firewall work for reaching Anthropic from an MCP tunnel deployment in Claude Enterprise. The port is 443 TCP, outbound. `api.anthropic.com` is contacted by `setup`, the setup component, while `maple.relay.anthropic.com` and `elm.relay.anthropic.com` are contacted by `tunnel-client`, the tunnel client. Working DNS is also required. These components belong to the tunnel stack, which needs only DNS and outbound connections.